**Setting name for disabling streaming to a model gateway? Self-hosted Claude Managed Agents, upgrading from 0.15.0, and the gateway is the `anthropic-messages` kind.**

It's `inference.gateway.streaming`, and you set it to `false`.

You need this when your `anthropic-messages` model gateway rejects streaming and you're upgrading from release 0.16.0 or earlier. In that setup, model calls from the new release can fail if you leave the setting alone. Put the value in the new release's files only, and prepare it while the old release is still up. A gateway that accepts streaming doesn't call for this change.